# Walkthrough: on-demand reviews in a busy repository with Code Review for Claude Code

A github.com repository receives many pull requests (PRs), and the team wants Code Review for Claude Code on only some of them. The feature requires a Team or Enterprise plan without zero data retention enabled.

An owner opens Organization settings > Claude Ship (claude.ai/admin-settings/claude-ship), turns on the switch under Review, and clicks "Turn on." The owner connects GitHub if prompted, installs the Claude GitHub App, chooses the repository, and sets its **Review Behavior** dropdown to Manual. Repositories on a self-hosted GitHub Enterprise Server (GHES) instance would follow a separate setup guide. The Manual trigger suits high-traffic repositories because reviews begin only when someone asks for one.

Marco has write access and an open, non-draft PR, all of which are required. He posts a top-level PR comment, not an inline comment on a diff line, with the command at the start:

```
@claude review
```

One review runs, and his later pushes don't trigger more. This comment works in any enabled repository, whichever trigger is configured.

The change grows, and Marco wants each push examined:

```
@claude review always
```

This starts a review and opts this PR into push-triggered reviews from then on. If a review is still running when he makes a request, the request is queued until the in-progress review completes.

Once the PR settles, he turns the push-triggered reviews off:

```
@claude review stop
```